A product engineer at an education company hits a bug in the quiz-grading feature. She suspects a coworker may have reported it already, and she also wants the repair written up as tracked work once the cause is known.

The `/debug` skill in the Engineering plugin, part of Anthropic's knowledge-work-plugins repository on GitHub, covers both needs if a project tracker is connected. The skill names that tool with the placeholder `~~project tracker`. When one is connected, the skill tells Claude to:

- Search for related bug reports or known issues.
- Create a ticket for the fix once it is identified.

The search addresses her question about an earlier report. The ticket has a timing condition: it is created after the fix has been identified. She begins by typing `/debug` with the error message or a description of the grading problem.